The head of a middle school math department is sorting out which materials produce grades and which only inform teaching. He wonders where the output of Anthropic's `k12-check-for-understanding` skill belongs.

It belongs on the ungraded side. The skill defines a Check for Understanding (CFU) as "small on purpose": a five-minute read of where a class is, and not an assessment event. A CFU is read for what it reveals and is not scored. For that reason the skill treats a quiz, a test, a practice set or a bare answer key as a different job. Its description names a numbered quiz and a bare answer key as examples of what falls outside its scope. What it does produce is 1–3 math items and a teacher guide that says what each response reveals and what to do next.